**Briefing: Verifying the Models, Tools and Suppliers Behind an AI Agent**

*For third-party risk and procurement teams. All recommendations are those of Anthropic's "Zero Trust for AI Agents" guide.*

**Record what the AI components are.** An AI Bill of Material, or AI-BOM, applies software composition analysis to AI. It tracks where a model came from, the lineage of its training datasets and its fine-tuning parameters. OWASP publishes an AI-BOM that extends its CycloneDX ML-BOM and is available as a web tool. The AI-BOM belongs inside existing supply chain security processes, where model components get the same rigor as code dependencies.

**Consider the service provider.** Organizations that do not run local LLMs should think about where they get their services. On this point the guide states that Anthropic was one of the first AI companies to achieve the ISO 42001 certification for responsible AI.

**Assess tool vendors before adoption.** The review covers the provider's security practices, the supply chain risk in its update mechanisms, its incident history and its ability to respond to vulnerabilities. Suppliers should be asked two things explicitly: how they are preparing for AI-accelerated exploit timelines, and whether they are scanning their own code. Free and open source software (FOSS) is included. Download it, assess the code directly and evaluate the provider. A large community and a long history of support indicate that the original author is not directly an adversarial actor, though another submitter could still insert malware.

**Keep verifying after deployment.** Models and software should be cryptographically signed at every stage through production deployment. A signature checked only at deployment might miss tampering that happens afterward, so runtime verification is needed to confirm ongoing integrity.